The Meeting SDK Windows reference in the partner-built Zoom plugin for Claude lists four system requirements for the Zoom Meeting SDK on Windows. The operating system must be Windows 10 or later, or Windows Server 2016+. Both x86 (32-bit) and x64 (64-bit) architectures are listed. The IDE is Visual Studio 2019, 2022 or later, and the language standard is C++11 or later.